**Q: My Managed Agents session went idle, so I sent another message to nudge it along, and I got a 400. Retrying gives the same thing. What's blocking it?**

Check whether the session ran into its budget. List the session's events and read `stop_reason` on the most recent `session.status_idle` event. If the value is `budget_reached`, the session is paused at its session budget, and Claude Managed Agents answers any further `user.message` event with a 400.

Sending the message again won't help. Only two actions resume the session: changing the budget or removing it. If your code automatically replies whenever the `session.status_idled` webhook arrives, add the `stop_reason` check first, so that a budget pause goes to whatever logic decides on the budget instead of into a loop of rejected messages.